**Q: A user's laptop is about to be rebuilt. My understanding is that `/export-data` in Claude for Microsoft 365 Install saves only their chat history. Correct?**

Not quite, because it exports more than that. The `/export-data` command of the Claude for Microsoft 365 Install plugin exports a copy of four things from a user's Claude Office add-in: chat history, skills, MCP registrations, and settings. The plugin's listing in the Claude marketplace ties the command to the situation you describe and says the export is made "before a machine is rebuilt," so the time to run it is ahead of the rebuild.